A property management firm runs three chat assistants on the Claude API: one for tenants, one for contractors and one for the leasing office. To save effort, the developer sends all three the same master list of thirty-odd callable functions. The tenant assistant, which mostly logs repair requests, now has to choose among invoice approvals, lease drafting and vendor lookups as well.

Those functions are user-defined tools, each described to Claude by a name, a description and a JSON Schema for its inputs. Anthropic's tool use guidance warns that too many tools can confuse the model, and it advises limiting the count and keeping the set focused.

The fix is to stop sharing the master list. Tenant requests might carry only `create_repair_request`, `get_repair_status` and `get_building_notices`, while the contractor and leasing assistants each receive their own short selection.